**Does the directory structure work for Claude in practice?**

A folder layout can look sensible to its author and still need proof. Claude finds an Agent Skill's files by navigating the directory like a filesystem and reading them only when needed, so the author should confirm that this navigation succeeds. The evidence comes from giving Claude real requests and verifying that it makes its way through the structure. Skill authors know this check as testing file access patterns.